Holding Right Ctrl on Windows or Linux, or Right Command on macOS, is how a Claude Desktop user dictates text into another app. The user keeps the key pressed and speaks the intended text in their ordinary manner of talking. These are the keys for quick write, the dictation feature announced in beta in the Claude changelog on December 17, 2026.